**I'm new to administering Claude Desktop. Is a skill scan simply pass or fail?**

There are four possible results, not two. In Claude Desktop on third-party (3P), skill scanning checks user-added skills and uploaded plugins for malicious content, and each scan ends as one of these:

* **Pass**: the skill or plugin is usable.
* **Caution**: the skill or plugin is still usable.
* **Blocked**: the saved version failed the scan and can't be used.
* **Not reviewed**: the scan produced no result, and the saved version can't be used.

So **Pass** and **Caution** both let the user proceed, while **Blocked** and **Not reviewed** both keep the saved version out of use.